The Verification Portal link is something your organization sends to an end customer, a customer who uses Claude through your product or platform. You send it when that customer wants to use an Anthropic program through your platform. The Cyber Verification Program is one example of such a program. Sending the link is one of the paths connected to user profiles on the Claude API.